To fetch only the project tag values that start with certain text, such as those beginning with "eng", a caller can filter the List Project Tag Values request in the Claude Admin API (beta, for eligible Claude Enterprise organizations). Letter case is ignored, so "eng" matches both "Engineering" and "engineering". The filter text needs at least 1 and at most 256 characters, and it is passed in the optional `prefix` query parameter:

```
?prefix=eng
```